Running a one-person online shop, Luis signs in to the AWS Management Console in his browser as an IAM user. He would like Claude Code to use Amazon Bedrock under that same identity, without creating access keys.

The `aws login` command covers this. It signs him in through the browser with his AWS Management Console credentials and provides temporary credentials:

```bash
aws login
```

AWS recommends this method for people who access their account as the root user, as an IAM user, or through federation with IAM. Luis checks his AWS CLI version first, because the command needs 2.32.0 or later. His identity also needs the IAM policy described in AWS's instructions for `aws login`. A session lasts up to 12 hours, so once it ends he runs `aws login` again.